**The "Generate memory from chat history" toggle**

"Generate memory from chat history" is the organization-wide switch for Claude's legacy memory, which a small number of Team and Enterprise organizations still use. Owners and Primary Owners control it in Organization settings > Capabilities, and it is enabled by default. While it is on, individual users manage their own memory settings. When an owner disables it, Claude stops using and generating memory for all users, who cannot turn it back on themselves. Claude products with their own memory, like Claude Tag and Claude Science, are unaffected.